An online furniture store keeps several workspaces on Claude Platform on AWS. A developer wants the catalog team to view registered AWS KMS keys, and tries to confine that permission by putting the catalog workspace's ARN in the `Resource` field of a statement for `ListKeys` and `GetKey`.

That scoping does nothing. The external key actions manage the organization's customer-managed encryption key (CMEK) registrations, its record of registered KMS key ARNs, and they are account-scoped. A workspace ARN on `RegisterKey`, `GetKey`, `ListKeys`, `UpdateKey` or `DisableKey` has no effect. The statement should use `Resource: "*"`.

What the developer can still choose is the set of actions. Allowing only `aws-external-anthropic:GetKey` and `aws-external-anthropic:ListKeys` gives the catalog team read access to registrations without granting the three write actions.